**Why multi-step work suffers when the answer starts immediately**

Agent work, analysis and debugging share a trait: each takes several steps, and ideas need testing along the way. Claude Opus 5.6 produces text token by token (a token is a word or a piece of one), so a reply that begins right away is committing to an answer from its very first words, before any idea has been tried or any error caught. The Claude Platform feature that opens room ahead of the answer is thinking, and these multi-step tasks gain the most from it.